**Can I decode an MCP `tasks/list` cursor to jump ahead?**

*The `nextCursor` I get back from `tasks/list` looks like it has an offset buried in it. I was going to tweak it and skip a few pages. Any reason not to?*

Yes, the proposal forbids it. Under SEP-1686 (Tasks, created 2025-10-20) for the Model Context Protocol, a requestor, the party sending the `tasks/list` call, MUST treat pagination cursors as opaque tokens. That rules out both parsing a cursor and modifying it. Pass the `nextCursor` value back unchanged as the `cursor` parameter of your next request. A receiver that gets an invalid or nonexistent cursor must answer with JSON-RPC error `-32602` (Invalid params). SEP-1686 records the experimental tasks design shipped in the `2025-11-25` specification, and the current specification is authoritative for later changes.